**Q: I remember reading that CoCounsel customers think it could halve the time their work takes. Am I remembering that correctly?**

You are. Anthropic's guide "Building effective AI agents" quotes customers of CoCounsel, the Thomson Reuters platform for legal and tax professionals that runs on Claude in Amazon Bedrock, as saying they "can easily see it cutting the time in half, maybe even more." Customers also described its efficiency as "staggering," and the guide quotes the view that it frees professionals to "focus on higher-level, more strategic work." The time saving is worded as what customers say they can see it doing, so it is best read as their own assessment.